**Decision guide: a Claude API telemetry destination is disabled**

A telemetry destination is an OpenTelemetry destination that receives spans exported by the Claude API for an organization. When one is disabled, begin by reading it. This call returns its configuration, its state and its most recent delivery results:

```
GET /v1/organizations/telemetry_destinations/{destination_id}
```

**Who disabled it?** The `reason` on the disabled state, of type `TelemetryDestinationDisabledReason`, answers this.

- If the reason is `caller`, a caller disabled the destination.
- If the reason is `sustained_failure`, `invalid_address` or `redirect`, the API disabled it automatically. The OpenTelemetry export guide describes when the API does so.

**Can it be checked while still disabled?** Yes. The test endpoint accepts disabled destinations:

```
POST /v1/organizations/telemetry_destinations/{destination_id}/test
```

A test alters neither the configuration, nor `state`, nor the delivery results in `delivery_health`, so a disabled destination remains disabled whatever the outcome. When repeating tests, wait 10 seconds between tests of one destination, since an earlier request may receive status 429.

**Can an automatic disable be undone?** All of them can. An update that sets `state` to `enabled` reverses any of the three automatic disables.

**What if someone disables it again?** Setting `disabled` on a destination that is already disabled keeps the reason it has. A destination that the API disabled with `redirect`, for example, still shows `redirect` after such an update and does not switch to `caller`.